Claude Platform on AWS exposes the Claude API, with paths of the form `/v1/{endpoint}`, at the base URL `aws-external-anthropic.{region}.api.aws`. Amazon Bedrock uses other hosts and API surfaces. Its `bedrock-mantle` endpoint serves the Messages API at `/anthropic/v1/messages` on `bedrock-mantle.{region}.api.aws`. Its `bedrock-runtime` endpoint serves Bedrock Converse and InvokeModel on `bedrock-runtime.{region}.amazonaws.com`.